# Capacity planning questions about programmatic tool calling on the Claude API

Programmatic tool calling is the Claude Platform feature in which Claude's code, running in a code execution container, invokes your tools without a model round trip per call. It requires the code execution tool at version `code_execution_20260120` or later. Claude Haiku 4.5 accepts those tool versions but does not support the feature.

**How is it priced?**
It follows the pricing of code execution.

**If a tool returns a very large result to Claude's script, do those tokens count?**
They do not. A tool result that answers a programmatic call is excluded from input and output token usage. Usage includes only the final code execution result and the response that Claude writes.

**Does putting many calls in one script avoid rate limits?**
No. The rate limits for regular tool calls apply equally to programmatic ones, and every call issued from code execution is counted on its own. A script that checks 50 endpoints with one call apiece contributes 50 calls.

**What savings are typical?**
Across production API traffic, requests whose `tools` array holds between 10 and 49 tool definitions typically use 20 to 40 percent fewer tokens with programmatic tool calling turned on. Workload shape determines the actual figure, so treat that range as a guide.

**Do the savings reduce accuracy?**
They did not in one of Anthropic's internal evaluations on a production Claude model. On an agent benchmark for project management that used 75 tools, turning the feature on cut billed input tokens by roughly 38 percent, and task accuracy held steady.